**Scaling the `region` of a `zoom` call**

`region` gives `zoom`, a tool in the beta computer toolset of Anthropic's Python and TypeScript SDKs, the two corners of an area to show. A driver whose screenshots differ in size from the display scales it by the factor already applied to `coordinate` and `start_coordinate`. Returning the zoomed image changes nothing afterward: the next points from a supported model such as `claude-opus-5-6` remain pixel positions in the full screenshot. A click or scroll that has no `coordinate` acts at the cursor, leaving nothing to convert.